**`include_partial_messages` and tool calls**

`include_partial_messages=True` is the Python Claude Agent SDK option that enables partial message streaming; its TypeScript counterpart is `includePartialMessages: true`. It affects tool calls as well as text. With it set, tool calls stream incrementally, which lets you track when a tool starts, receive its input while it is generated, and see when the call completes.

```python
from claude_agent_sdk import ClaudeAgentOptions

options = ClaudeAgentOptions(
    include_partial_messages=True,
    allowed_tools=["Read", "Bash"],
)
```